**`evaluatedPermission`, `EvaluatedPermission` and `evaluated_permission`: one field, three spellings**

`evaluated_permission`, spelled `evaluatedPermission` in Java and PHP and `EvaluatedPermission` in C# and Go, is carried on each `agent.custom_tool_use` event in Claude Managed Agents (beta). That event is the agent's request to run a tool in your system, and the field tells your client how to treat it. With `allow`, execute the tool and send `user.custom_tool_result` immediately. With `ask`, a `user.tool_confirmation` goes out first, and the tool runs only after approval. A denied call gets no result from the client, because the server answers it.